**Existing Azure Key Vault keys as Claude CMEK keys**

An existing Azure Key Vault key qualifies as a customer-managed encryption key (CMEK) for Claude when its type is supported and it is tagged `anthropic-org-<ORGANIZATION_UUID>=true`, using your Anthropic organization ID in lowercase. Supported types are 256-bit `oct-HSM` (AES), and `RSA-HSM` or `RSA` at 3072 bits or larger. An untagged key fails verification. Adding the tag stands in for key creation only, so create Anthropic's service principal and assign the role as well.